On his first morning as department head at a secondary school, Kwame adds the Productivity plugin to Claude from the marketplace. Nothing is set up yet. He has no task list and no stored context about his staff, and he is unsure what to type first.

The answer is a single command:

```
/start
```

In the Productivity plugin, `/start` initializes tasks, memory and the visual dashboard. These correspond to the three components through which the plugin gives Claude a persistent understanding of a user's work: task management, workplace memory and a visual dashboard. Once they are initialized, Kwame can add tasks naturally in conversation, and Claude tracks their status in a markdown task list. The plugin's `/update` command has a different job, which is quick triage of stale items and checks for memory gaps.